A bioinformatics researcher is collecting her lab's Claude Code plugins into one catalog in the lab's own GitHub repository. She would like to call it `life-sciences`.

That name is unavailable for her plugin marketplace, the catalog defined by a `marketplace.json` file. Claude Code reserves its official marketplace names: `claude-code-marketplace`, `claude-code-plugins`, `claude-plugins-official`, `anthropic-marketplace`, `anthropic-plugins`, `agent-skills`, `anthropic-agent-skills`, `life-sciences`, `knowledge-work-plugins`, `claude-for-legal`, `claude-for-financial-services`, `financial-services-plugins`, `first-party-plugins`, and `claude-tag-plugins`.

There is one exception. A marketplace can carry one of these names when it comes from a `github` or `git` marketplace source under `github.com/anthropics/`. A marketplace source is the object that says where Claude Code fetches the marketplace file. The lab's repository lives under its own organization, so the researcher sets the `name` key to something else, such as `chen-lab-genomics`.